**My PowerShell guard hook in Claude Code already blocks tool calls when it fails, and I haven't set `onFailure`. I'm about to install Git for Windows. Will anything change?**

Yes. The blocking you see now comes from running on Windows without Git Bash. After Git for Windows is installed and Claude Code finds Git Bash, a hook with `onFailure` unset no longer blocks on failure. Add two fields to the hook first:

```json
"onFailure": "block",
"shell": "powershell"
```

The first makes a failure or a timeout block the call whether or not Git Bash is present, and it requires Claude Code v2.1.295 or later. The second keeps the hook running in PowerShell afterward instead of in Git Bash.